# Reading a Claude session setup line by line

The Swift below uses Claude for Foundation Models (beta, for the OS 27 betas), a package that makes Claude usable with Apple's `LanguageModelSession`. Three arguments configure Claude, and a fourth selects it.

```swift
let model = ClaudeLanguageModel(
  name: .opus5_5,
  auth: .appAttest(clientID: "clid_..."),
  fixedEffort: .xhigh
)
let session = LanguageModelSession(model: model)
```

**`name:`** takes a `ClaudeModel`. Here it is the constant for Claude Opus 5.5. When an ID has no constant, build the value and state what the model accepts, as in `ClaudeModel(id: "claude-experimental-x", capabilities: .init(samplingParams: false, effortLevels: [.low, .high]))`. No shortcut infers those capabilities. The package chooses request fields from them, and a rejected field is a hard error.

**`auth:`** has three forms. `.appAttest` ships an app with no back end, `.proxied` routes requests through a back end of your own, and `.apiKey` is strictly for development because anyone can pull a key out of a released app.

**`fixedEffort:`** pins one Claude effort level for all requests, and the model must accept that level. It wins over the framework's per-request reasoning hints. If only an occasional request needs extra effort, leave the argument out and give that request a custom reasoning level, `.custom("xhigh")` or `.custom("max")`, since the framework's named levels go no further than high.

**`model:`** decides who answers. Passing Apple's on-device model gets fast, private, offline handling of lightweight tasks. Passing Claude gets larger context, frontier reasoning, and server-side tools such as web search and code execution. The session API is the same either way, so this argument is the only one that changes.